**Two "still running" messages from `claude daemon stop`**

`is still running after SIGKILL` and `supervisor (pid=<pid>) is still running` both mean that `claude daemon stop` didn't end the old Claude Code supervisor, the process that runs background sessions for agent view (research preview). The first appears on macOS and Linux: wait for the process to exit, and restart your computer if it never does. The second appears on Windows, where you end the process yourself:

```bash
taskkill /PID <pid>
```

Run `claude agents` afterwards in either case.